# Reading `ant` flag values: plain text, structures, and paths

A flag value passed to `ant`, the Claude API's command-line tool, plays one of three roles, and its role determines its syntax.

**A scalar.** Simple fields correspond directly to flags, such as `--title` and `--environment-id` on the beta command `ant beta:sessions create`.

**A structure.** Short structured fields accept strict JSON or a looser YAML-like form, in which keys are unquoted and string quotes are optional: `--model '{id: claude-opus-5-6}'`. Arrays grow by repetition, since each use of a repeatable flag like `--tool` or `--event` adds one element.

**A path.** Flags designed for files take the path as it is:

```bash
ant files upload --file ./report.pdf
```

Inside a structure, a path needs marking. A quoted path that begins with `@` is a file reference, and `ant` replaces it with the file's contents in a string or binary field. References work in stdin documents too. The following call sends a local PDF to the Messages API:

```bash
ant messages create \
  --model claude-opus-5-6 \
  --max-tokens 1024 \
  --message '{role: user, content: [
    {type: document, source: {type: base64, media_type: application/pdf, data: "@./invoice.pdf"}},
    {type: text, text: "List the line items."}
  ]}'
```

No encoding step precedes it, because `ant` detects the file type and base64-encodes binary content. To override detection, write `@file://` for plain text or `@data://` for base64.

The marker has a side effect. Text that really starts with `@`, like `@username`, has to be escaped in a structured flag value or a stdin document. Look at the quotes within the YAML or JSON rather than the shell's: double-quoted YAML or JSON takes `"\\@username"`, while single-quoted or unquoted YAML takes `\@username`.